Rosa is planning a community garden grant application with Claude over several weeks. She starts a fresh chat for the budget, another for the narrative and another for the timeline, and in each one she has to re-explain the garden's goals and the funder's priorities so the pieces match.

Project instructions in Claude are particularly useful here. They suit focused tasks and situations where Claude needs to keep consistent context across multiple conversations within the same project. Rosa can create a project for the grant, describe the goals and priorities in its instructions, and hold the budget, narrative and timeline chats inside it.

Those instructions apply only to chats in that project. Projects are available on free accounts too, up to five of them.